A made-up example of a CI incident worked from alert to resolution appears among the test fixtures of Anthropic's On-Call Kit, the repository anthropics/oncall-kit. The sequence opens with a `ci-failure-rate` alert. Scoping comes first, breaking failures down per pipeline with `sum(ci.test.failures) by (pipeline)`, followed by a timeline check against releases and recent merges, then a complete read of one failure log rather than its summary. The responder blames a runner image update env regression, pins the image, and closes the incident only after metrics return to baseline. That thread, dated 2026-06-25 and labeled fictional, is INC-2011, stored at `test-fixtures/corpus/threads/INC-2011.md`.